**What counts as running for srt on Windows**

The profile read grant of Anthropic Sandbox Runtime (srt) on Windows (alpha) may change only when none of the user's sandbox sessions or commands is active, so srt tracks all of them. A wrapped command that has no session behind it is tracked through its own registration, which lasts while it runs and takes `srt-win`'s lock one additional time per command. Sessions, regardless of what they were granted, are registered with `srt-win` by `initialize()`.